**Decision guide: which Claude Code variable or option fits the need**

Claude Code releases between 1.0.88 and 2.0.8 introduced several controls for models, networking and the shell. Start from the goal, then check that the installed version is at least the one shown.

**The `opus`, `sonnet` or `opusplan` alias needs controlling.** Use `ANTHROPIC_DEFAULT_OPUS_MODEL` and `ANTHROPIC_DEFAULT_SONNET_MODEL`, both introduced in 1.0.88. On Amazon Bedrock, the default Sonnet model varied by release. It became Sonnet 4 in 1.0.88 and `global.anthropic.claude-sonnet-4-5-20250929-v1:0` in 2.0.8. Between those two, 2.0.1 skipped the Sonnet 4.5 default change for Bedrock and Vertex.

**Some hosts should not go through the proxy.** Specify their hostnames and IPs in `NO_PROXY`, supported from 1.0.93.

**BashTool should not use a login shell.** Give `CLAUDE_BASH_NO_LOGIN` the value 1 or true. It has been available since 1.0.124.

```bash
export CLAUDE_BASH_NO_LOGIN=true
```

**An MCP server needs dynamic headers.** Use the `headersHelper` configuration from 1.0.119.

**MCP OAuth tokens should be renewed ahead of expiry.** Claude Code has refreshed them proactively, before expiration, since 1.0.110.

**A custom status line needs the 200k-token indicator.** Read `exceeds_200k_tokens`, which has been part of the status line input since 1.0.88.

**A Windows user wants to paste an image.** The alt + v shortcut, added in 1.0.93, pastes images from the clipboard.